`--host-config-snapshot memory` makes the Claude Code self-hosted runner hold its whole startup snapshot of the host config directory on the heap, up to a cap of 64 MiB. Over the cap, sessions start without host config and show a notice saying so. The mode is also the fallback: when the runner can't write the `disk` snapshot, it logs the failure and uses `memory` for that run. The flag requires Claude Code v2.1.271 or later, within self-hosted environments (public beta on Team and Enterprise plans).

```bash
claude self-hosted-runner --environment-secret-file /etc/runner/secret \
  --host-config-snapshot memory
```